**My bash script grabs the first element of `content` from a Claude Messages API response and expects the tool call there. This time it got "Let me check the weather." Did Claude skip the tool?**

Look at the rest of the array, because one assistant turn can hold a text block as well as the call. The call itself is a content block of type `tool_use`, which carries `type`, `id`, `name` and `input`:

```json
[
  {"type": "text", "text": "Let me check the weather."},
  {"type": "tool_use", "id": "toolu_abc123", "name": "get_weather", "input": {"location": "Paris"}}
]
```

In that block, `name` is the tool Claude wants run, `input` holds the arguments, and `id` labels this call so your result can refer back to it. Select by type instead of by position. With the JSON response saved in `$response`:

```bash
echo "$response" | jq '.content[] | select(.type == "tool_use")'
```